A hotel's concierge chat is supposed to speak Italian throughout. The developer never said so in any instruction and has been counting on guests typing Italian, though many mix in English hotel terms or paste English booking emails mid-conversation.

Without an instruction, Claude infers the response language from the conversation. A production application should state the target language explicitly and not depend on that inference. The most reliable location is the system prompt, the `system` parameter of a Messages API request, because it holds the instruction stable across every turn. In Python:

```python
client = anthropic.Anthropic()

message = client.messages.create(
    model="claude-opus-5-6",
    max_tokens=1024,
    system="Always respond in Italian, regardless of the language the user writes in.",
    messages=[{"role": "user", "content": "What time is breakfast?"}],
)
```

The language rule lives outside the guests' messages and needs no repeating in them.